**_scroll and _scroll_to (browser-use-demo)**

`_scroll` and `_scroll_to` are the scrolling methods in `browser_use_demo/tools/browser.py`, in the browser-use-demo quickstart of the anthropics/claude-quickstarts repository. On 10/14/25 they were enhanced to return a screenshot after each scrolling action. A 0.5s stabilization delay comes before the screenshot so that it shows the new viewport content. The model therefore gets visual feedback after a scroll, which is consistent with how the navigate action behaves.